**A pairing session: wiring a dream into a coding agent**

Mara and Tom were adding dreams, the research preview feature of Claude Managed Agents, to a Python service. They had created a dream, an asynchronous job that reads a memory store and past sessions and writes a cleaned-up output store.

"It came back `pending`," Tom said. "Can the web request wait for it?"

"A dream usually needs minutes to a few hours, depending on how many transcripts you gave it," Mara answered. "Poll by ID in a background worker."

```python
while dream.status in ("pending", "running"):
    time.sleep(10)
    dream = client.beta.dreams.retrieve(dream.id)
```

Tom noticed that he had passed the wrong sessions. Mara told him to call `client.beta.dreams.cancel(dream.id)`, which takes a `pending` or `running` dream to `canceled` at once. "Calling it twice is harmless, since it's a no-op on a canceled dream. On a `completed` or `failed` dream you'd get a 400."

The second dream reached `completed`. "Now the `memory_store` entry in `outputs` points to a fully populated store," Mara said. "It's an ordinary store in our workspace, so let's read it in the Claude Console, or through the Memory Stores API, before using it." They liked the result and attached it:

```python
output_store_id = next(
    output.memory_store_id for output in dream.outputs if output.type == "memory_store"
)
session = client.beta.sessions.create(
    agent=agent_id,
    environment_id=environment_id,
    resources=[{"type": "memory_store", "memory_store_id": output_store_id}],
)
```

"And if it had been bad?" Tom asked.

"We'd delete or archive that store. We could also have attached it alongside the input store instead of replacing it."